**Tickets arrive in several languages. One classifier per language, or translate everything first?**

With Claude, you need neither separate models nor an extensive translation process. Those two options are what traditional ML approaches typically require for each supported language. Claude's multilingual capabilities allow it to classify customer support tickets written in various languages, so a ticket router built on the Claude API does not have to maintain a model for every language it handles. That streamlines support for a global customer base. Wanting multilingual support without maintaining separate models is one of the key indicators for choosing a large language model such as Claude over traditional ML for ticket classification.